Switching off one tool while leaving the rest of the Claude Managed Agents toolset on takes two levels of settings. A per-tool entry such as `{"name": "web_fetch", "enabled": False}` targets a single tool and belongs in the list called `configs`. Values meant for the whole `agent_toolset_20260401` toolset, like `enabled` or `permission_policy`, are placed in `default_config`. In Python:

```python
tools = [{
    "type": "agent_toolset_20260401",
    "default_config": {"enabled": True, "permission_policy": {"type": "auto"}},  # whole toolset
    "configs": [
        {"name": "web_fetch", "enabled": False},   # one tool
        {"name": "web_search", "enabled": False},  # one tool
    ],
}]
```